The `/explore-data` skill, which profiles tables and files in Anthropic's data plugin (anthropics/knowledge-work-plugins), sets out five checks for date and timestamp columns:

```
min date, max date
null dates
future dates (if unexpected)
distribution by month/week
gaps in time series
```

The future-dates check is conditional and applies when such dates are unexpected. Columns like `created_at`, `updated_at` and `event_date` are the skill's examples of temporal data.